**Keep and stop rules in `hillclimb`**

The `hillclimb` search in the Claude API skill advances one proposed change per round and runs the full evaluation set on it. Two conditions must both hold for the change to stay: the measured number moved, and the predicted mechanism is visible in the usage data. For a step that lowered Claude Opus 5's effort to `low`, the status line read in part:

```
mechanism confirmed (output tokens -34% with calls flat)
```

Three consecutive rounds without a gain end the search, and the winner is then confirmed on fresh runs.